**The parts of an Agent Skills test case**

A test case in an Agent Skills eval (a structured evaluation of a skill's output) consists of three parts. The **prompt** is a realistic user message, the kind of thing someone would actually type. The **expected output** is a human-readable description of what success looks like. The **input files** are the files the skill needs to work with, and they are optional. A case for a CSV skill might pair a request for a revenue chart with a sales file and a description of the finished chart.